# Worked Example: From Learning Component to Distractors

Suppose a teacher asks for a short check on a fractions standard, the Learning Commons Knowledge Graph connector is connected, and the standard has been resolved to its `caseIdentifierUUID`, the identifier that later calls take. The `k12-check-for-understanding` skill in Anthropic's anthropics/k12-teacher-skills repository directs Claude to make calls that include these two before designing any item:

```
find_learning_components_from_standard(caseIdentifierUUID)
find_misconceptions_for_standard(caseIdentifierUUID, subject="Mathematics")
```

**Choosing the scope.** The first call returns learning components, the granular learning targets that together make up the standard. Each is a candidate anchor for the check's scope. Claude is told to read the whole set, because the first one returned is not the most assessable.

**Respecting the component's limits.** Imagine that the chosen component carries a set of allowed denominators. Every item then stays inside that set. The rule is general: number ranges, denominator sets, operation types and representational forms attached to a component all bind item design.

**Picking errors.** The second call returns research-grounded student errors plus instructional guidance. The errors drive the design of distractors, the wrong answer choices. The guidance converts "revisit prior-grade content" into a named sub-skill or task type. Claude prioritizes the 3–5 errors most relevant to the confirmed component, not to the fractions standard as a whole, and records each one as a prerequisite gap or an on-grade confusion.

**Handling a shortfall.** If only two of the returned errors bear on the component, the count is below three. The skill then has Claude fill the remaining slots from its own knowledge, under a firm limit: it must never manufacture a documented error.